An in-house red team at a manufacturer wants Claude's help with adversary emulation, but its analysts also handle malware analysis every day. Their lead, Omar, worries that asking for the more offensive level of access will leave the team with nothing during a long review.

Anthropic's Cyber Verification Program (CVP) addresses this concern. The program has three tiers: Defense Access, Red Team Access, and Specialized Access. An applicant for Red Team Access or Specialized Access who qualifies for a lower tier receives that lower tier while Anthropic reviews the rest of the application.

Omar can apply for Red Team Access from a Claude Console or Claude Enterprise organization. If the company qualifies for Defense Access, which covers malware analysis and incident response, it gets that tier during the wait. The interim access depends on actually qualifying for the lower tier.